**I exported Access Transparency events for our whole corporate family into one file. Can I prove them all against the same log in one go?**

No, because there is no shared log to prove them against. Each child organization has its own Access Transparency transparency log (beta) and its own origin, the fixed string that names the log: `axt.anthropic.com/<your organization UUID>`. A parent organization therefore verifies its children one at a time.

With Anthropic's `axt-verify` tool, running `events FILE` on a mixed export fails every event whose `organization_uuid` differs from the UUID you passed with `--org`. Split the export by organization first, then verify each part with its own `--org`. One parent-organization key can still read every enrolled child's log.